**Q: So a computer `double_click` call with no coordinate is still valid, and it clicks wherever the cursor already is?**

Right. In the Claude beta Messages API, the computer toolset's `double_click` tool takes a `BetaComputerDoubleClickInput`. The action is a double-click of the left mouse button. When `coordinate` is supplied, the double-click lands at that (x, y) pixel coordinate. When `coordinate` is omitted, it happens at the current cursor position. The browser toolset has its own tool that is also named `double_click`, so check that the block's `toolset_name` is `"computer"` before applying this rule. The computer toolset's `cursor_position` tool reports where the cursor currently is.